**Q: meeting-ai-overview is just a feature tour of Meeting.ai, correct?**

No, its scope is wider than that. In the Meeting.ai plugin for Claude, the meeting-ai-overview skill does apply when a user asks what Meeting.ai can do, but it is also meant for questions about that user's own material in Meeting.ai. The Claude marketplace listing names meetings, notes, transcripts, action items, contacts, Drive files, exports, tags, sharing, and workspaces. A question about the action items from a meeting, or about tags or exports in Meeting.ai, is therefore a case for meeting-ai-overview too.